An IT administrator at a university lab gets a ticket: Claude answers researchers in one Slack group DM but stays silent in another that a postdoc created this week. The postdoc assumes the app is broken.

Silence in a group DM isn't necessarily a fault. With Claude Tag, which is Claude working in Slack, who is in a group DM can change whether Claude answers there. Admins also have settings that stop Claude from answering in group DMs.

That gives the administrator two things to check. He can compare the participants of the silent conversation with those of the working one, and he can review the admin settings that stop Claude from answering in group DMs. Where Claude does answer in a group DM, it acts with its own service accounts, uses the connections an admin set for the workspace and the organization, and bills the organization.